A theater company's stage-management app has a script that clears out Claude projects for shows that have closed. One removal comes back as a 503 saying that the delete was not run, and the developer can't decide whether to queue it again or drop it.

The Compliance API answers that in a response header. When a project delete, or a delete of one of its files, in the new projects experience returns a 503 with `deletion_not_run` in `error.details.error_code`, read `x-should-retry`. If it is `true`, retry with exponential backoff (start at 1 second, double up to 60 seconds) and allow for the condition lasting a while. If it is `false`, stop, because each retry gets the same response.

```python
# Python, where resp is the HTTP response to the DELETE
should_retry = resp.headers.get("x-should-retry") == "true"
```

An earlier request for the same project might already have deleted some of its sessions.